**Q: Tuning Claude latency on an eval. Pick the model first, then effort, then thinking?**

No. In a measured latency search, the staged comparison of latency changes for a Claude API workload, those three are swept together. Each combination of model x effort x thinking is called a **configuration**, and the configurations are what the sweep compares. A given model at one effort level and the same model at another effort level are two separate configurations.

Caching comes before that sweep and is measured first. So after the plan is agreed and the baseline (your current setup) has run, the order is: measure caching, then sweep model, effort and thinking jointly.